**Q: How do I prove that Claude Approvals actually stops a merge after I enforce it?**

Open a GitHub pull request that changes a file under `.claude/`. Both Claude Approvals starter policies ask for two people on such a change, through this rule in `.claude/approvals.yml`:

```yaml
  - purpose: "A change in a .claude folder takes two people."
    paths: ["**/.claude/**"]
    nested: inherit
    verdict: { claude: comments, seats: 2 }
```

When the check finishes, look for two signs. Its title reads **Waiting on human review from any person (1/2)**, and GitHub's merge box lists the check as required. Run this test last, after deleting `mode: observe`, rerunning Approvals on open pull requests and requiring the **Claude Approvals** check in GitHub.